Hardware isolation with confidential computing is the Advanced tier for resource boundaries in Anthropic's guide "Zero Trust for AI agents". It deploys agents in hardware-isolated environments using technologies like AMD SEV or Intel TDX, implements microVM architectures on lightweight hypervisors, and verifies the integrity of the execution environment through attestation. The guide says this goes further than sandboxing by ensuring that not even the host operating system can inspect or tamper with agent workloads.